**Code has nowhere to start a session in Claude Desktop on 3P**

When Code in Claude Desktop on 3P (third-party) has no place to start a session, one possible cause is that local sessions are disabled while the SSH allowlist permits no host. Listing hosts in `sshHostAllowlist` gives Code somewhere to start. Connecting over SSH to `localhost` is no workaround, because the app regards it as local. Any other name for the user's own device has to be kept off the allowlist to be blocked. The key that disables local sessions, and so makes the allowlist necessary, is `disableDesktopLocalSessions`.